# Practice Problems: Checking a Result of a Claude API Latency Search

A measured latency search weighs many latency changes for a Claude API workload on an eval. The baseline is the current setup, and a kept change is one that did its job when measured. All numbers below are invented for practice.

**Problem 1.** The baseline waits 9.0 seconds and a result waits 4.0. With caching off, the result waits 6.0. With effort back at the baseline's level, it waits 7.5. The two movements total 5.5 seconds against a gain of 5.0. Is something wrong?

*Answer:* No. Changes interact, so shares need not sum to the whole gain. The shares are still incomplete, because each one also needs the movement in quality and in cost per task when that change alone is removed.

**Problem 2.** A result uses fast mode and the baseline does not. How is fast mode treated?

*Answer:* As a kept change. Model, effort, thinking and fast mode are each tested by restoring the baseline's value wherever the result differs. Caching gets its single removal as well.

**Problem 3.** Removing one kept change moves nothing measurable on what it targets. Adding a change that was left out helps. What happens next?

*Answer:* The first change comes out, since fewer changes is better, and the second goes in. The check then repeats once on the new result.

**Problem 4.** A result ran in one full pass during the removal check and in the final re-run, and in no others. How is it reported?

*Answer:* As provisional. The removal pass counts for every configuration it ran, which makes two full passes, and the standard for each result and the baseline is three, with the final re-run included.